# Archive, delete or remove? A guide for the Anthropic Rust SDK's organization resources

The method for retiring something under `client.organization()` in the Anthropic Rust SDK depends on the resource.

**Choose `archive` for a federation rule, service account or workspace.** None of the three has `delete`. Archiving sends `POST` to the resource's `/archive` path, and the awaited value is the resource itself: `FederationRule`, `ServiceAccount` or `Workspace`.

- Workspace: `client.organization().workspaces().archive(WorkspaceArchiveParams)` sends `POST /v1/organizations/workspaces/{workspace_id}/archive`.
- Federation rule: `client.organization().federation().rules().archive(RuleArchiveParams)` sends `POST /v1/organizations/federation_rules/{federation_rule_id}/archive`.

**Choose `delete` for an invite.** On `client.organization().invites()`, `delete(InviteDeleteParams)` sends `DELETE /v1/organizations/invites/{invite_id}` and returns `InviteDeleteResponse`.

**Choose `remove` for an organization user or workspace member.** It also sends `DELETE`.

To inspect or change something first, these methods are available:

| Resource and base path | `POST` base | `GET` base | `GET` base + ID | `POST` base + ID |
| --- | --- | --- | --- | --- |
| Workspaces, `/v1/organizations/workspaces` | `create(WorkspaceCreateParams)` | `list(WorkspaceListParams)` | `retrieve(WorkspaceRetrieveParams)` | `update(WorkspaceUpdateParams)` |
| Federation rules, `/v1/organizations/federation_rules` | `create(RuleCreateParams)` | `list(RuleListParams)` | `retrieve(RuleRetrieveParams)` | `update(RuleUpdateParams)` |
| Invites, `/v1/organizations/invites` | `create(InviteCreateParams)` | `list(InviteListParams)` | `retrieve(InviteRetrieveParams)` | none |

The ID segments are `{workspace_id}`, `{federation_rule_id}` and `{invite_id}`. The `list` calls return `Page<Workspace>`, `Page<FederationRule>` and `Page<OrganizationInvite>`, and the other calls in the table return a single `Workspace`, `FederationRule` or `OrganizationInvite`.